# Worked Example: Reading an Issuer and a Rule in the Claude API Compliance Feed

Below are two abridged activities of the kind returned by GET `/v1/compliance/activities`, with illustrative values. The first records an OIDC federation issuer, which is a registered external identity provider.

```json
{
  "type": "platform_federation_issuer_created",
  "federation_issuer_id": "fdis_...",
  "issuer_url": "https://idp.example.com",
  "jwks_source": "explicit_url",
  "jwks_url": "https://idp.example.com/keys"
}
```

Because `jwks_source` is "explicit_url", the token-signing keys come from a fixed JWKS URL, and `jwks_url` shows where the issuer publishes them. No other source carries `jwks_url`. Had the source been "discovery", the keys would come from the issuer's OIDC discovery document, and only then could `discovery_base` appear, giving a custom base URL for that document if one was registered. The value "inline" would mean that keys were supplied directly at registration. Those three are the typical values, and any unrecognized source is stored verbatim.

The second activity records a federation rule that trusts this issuer.

```json
{
  "type": "platform_federation_rule_created",
  "federation_rule_id": "fdrl_...",
  "federation_issuer_id": "fdis_...",
  "target_type": "service_account",
  "target_id": "svac_...",
  "match_subject_prefix": "repo:acme/*"
}
```

The matcher "repo:acme/*" applies to the token's `sub` claim. Its trailing `*` makes it a prefix match, so a subject starting with "repo:acme/" fits. Without the `*` the match would be exact, and an empty value would match any subject. The optional `match_audience` would show the token audience if the rule set one.

Here `target_id` identifies the service account. A "user" rule omits it, since the user is found by token-claim lookup, and `target_lookup_attr` (user rules only) names the rule attribute that resolves the user. An "oauth_app" rule also omits it and uses `oauth_app_id`, such as "clid_...", which no other target type has.